**Matching a token to one key out of a mixed set**

Fetching the signing keys for signing in with Claude (beta) from `jwks_uri` returns two kinds of key: RSA for RS256 and P-256 elliptic curve for ES256. An app doesn't need to guess which one signed a given ID token. Each published key is labeled with two values that the signed token repeats in its header, so the app compares them. Those labels are `kid` and `alg`.